Ingrid, who runs IT for a small medical-scheduling software firm, is preparing a Google Cloud project so that her developers' code scans can run there. She needs a list of what to turn on.

For the Claude Security Plugin's GitHub Action on Google Cloud's Agent Platform, she first decides on a project, knowing that the job's role can call every model and endpoint in it. In that project she enables five `.googleapis.com` APIs: `iam`, `cloudresourcemanager`, `iamcredentials`, `sts` and `aiplatform`.

Next, in Model Garden, she enables the three models that the action needs (Claude Fable 5.2, Claude Sonnet 5 and Claude Opus 4.8) in the region that the workflow passes as `vertex_region`. Regional endpoints serve only older models; the plugin's sample uses `vertex_region: global`.

Fable has two prior steps. Ingrid must first accept Google's Advanced AI Safety Addendum and enable prompt-response sharing with Anthropic.